A legal operations manager at a mid-sized manufacturer keeps a running note of tool updates that might matter to the in-house lawyers. One of them asked her whether anything had changed for people who negotiate contracts in Word, and when.

The entry she needed appeared in the Claude changelog on December 16, 2026. Anthropic announced there that Claude for Word now lists its edits to a counterparty's markup in one place, as tracked changes. A counterparty's markup means the edits the other side of a negotiation has made to a shared draft. The changelog tagged the update for the Legal department, under the Claude product, and titled it "Claude for Word now lists its redlines in one place." Her note to the lawyers recorded the date, the product name, and the point that each listed change can be accepted or rejected.